A business that keeps its books in MYOB, NetSuite, QuickBooks, Xero or Zoho Books meets the ledger requirement for running month-end in Anthropic's small-business plugin, and none of the five is ranked above the others. Six further tools are drawn on when connected: Gusto, PayPal, Ramp, Shopify, Square and Stripe, with statement or CSV uploads as the fallback. These connection rules belong to the plugin's close-month skill.